Enterprise Frontier Safeguards (EFS, in beta) on Google Cloud's Agent Platform can be used with the Cyber Verification Program on Claude Models on Google Cloud (Google managed). Using the setup guide from its Anthropic account team, the organization completes two steps:

1. Set up its buckets.
2. Opt the project in to EFS.

The second step is a distinct action, because neither Google's enrollment steps nor the bucket setup opts the project in.